Whichever Claude build path a team prefers, it has a starting point for commerce work. A team writing its own agent loop on the Messages API, one using the Claude Agent SDK, and one relying on Claude Managed Agents can each build shopping agents and merchant agents from the same open-source blueprint, because it runs on all three. Anthropic's guide to building from that blueprint is the commerce agent guide.